**`kms:EncryptionContext` conditions on an EFS customer's AWS key**

`kms:EncryptionContext:anthropic:org_uuid` and `kms:EncryptionContext:anthropic:user_profile_id` are the two conditions in the key policy of an AWS KMS key that a platform's customer creates for Enterprise Frontier Safeguards (EFS) on Claude Platform. They sit in a `StringEquals` block that replaces the one in Anthropic's AWS KMS guide:

```json
"StringEquals": {
  "kms:EncryptionContext:anthropic:org_uuid": ["<ORGANIZATION_UUID>"],
  "kms:EncryptionContext:anthropic:user_profile_id": ["<USER_PROFILE_ID>"]
}
```

The placeholders take the platform's organization UUID and the customer's user profile ID. The key must not be limited to specific workspaces.